A developer at a bicycle repair chain has one long service manual and wants Claude to answer mechanics' questions from it. She has the file open and no idea what to do with it first.

She is at the start of a retrieval-augmented generation (RAG) pipeline, which finds relevant text and passes it to Claude as context. In Claude Academy's "Building with the Claude API" course, two steps come before anything else. The first is chunking: the source document is broken into manageable pieces of text. The course's example uses two chunks, a "Medical Research" section and a "Software Engineering" section. The second is generating embeddings: an embedding model converts each chunk into a numerical embedding, which is a list of numbers. For her manual, that means splitting the text first and then running every chunk through the embedding model, so each chunk has its own embedding.